**`ContentBlockStopEvent#content_block` and cut-off blocks**

`ContentBlockStopEvent#content_block`, part of streaming in the Anthropic Ruby SDK, returns an `incomplete_*` block when the content block was cut off. This behavior came with version 2.25.0 on 2026-12-22, which made streaming handle both incomplete blocks and replayed output. The SDK's RBI and RBS type definitions were updated in that release to include the `incomplete_*` blocks.